**Q: We bill everything to client-matter numbers. Can Claude break our spend down that way, or do we have to invent some new scheme?**

You can keep your existing codes. On Claude Enterprise plans, project tags let your organization label projects, chats, and sessions with codes it already uses, such as a client-matter number, a charge code, or a work breakdown structure (WBS) code. You can then see most spend by tag, either in your organization settings or through the API.

Where the tag goes depends on where the work happens. Work done inside a project uses that project's tags. Work done outside a project can be tagged on the individual chat or session instead.